# Runbook: repairing a web tool setting on a live Claude Managed Agents session

**Applies to:** the `web_search` and `web_fetch` tools in `agent_toolset_20260401`.

**Trigger:** the session emits `session.error` and its status becomes `idle` when it first initializes a web tool.

**Why it happens.** Web tool settings are validated when an agent is created or updated, and when a session is created or updated with `tools`. The session validates them once more at first initialization of the tool. A setting that was accepted earlier and has since become invalid stops the session, which does not retry, so waiting changes nothing.

**Procedure**

1. Update the idle session's tools with the corrected setting.
2. Update the agent with the same correction, so that new sessions get the fix.
3. Send a new `user.message` to continue.

**If step 1 or 2 is rejected.** A 400 `invalid_request_error` can arrive even when every hostname is well formed, because three rejections depend on the provider:

- A listed domain is one that Anthropic's crawler may not access.
- `user_location.country`, which localizes `web_search`, is unsupported. The message ends `not a country the search provider supports`.
- `user_location.timezone` is not a valid IANA zone. A valid value looks like `America/Los_Angeles`.

**In a multiagent session.** Here a coordinator agent delegates to roster agents that run in their own threads. Step 1 changes the coordinator's `allowed_domains` or `blocked_domains`, and every thread is bound by the new lists from its next turn. The update does not rewrite a roster agent's own lists, which stay as they were defined at session create.